**The Abacum plugin for Claude is read-only, correct? It just answers questions?**

Not according to its tool list. The Abacum plugin's Claude marketplace page includes tools whose names refer to editing as well as reading. Seven tools concern input tables and edits:

- `abacum_find_input_tables`
- `abacum_describe_input_table`
- `abacum_read_input_table_rows`
- `abacum_preview_input_table_edits`
- `abacum_apply_input_table_edits`
- `abacum_edit_input_table_values`
- `abacum_preview_version_edits`

Going by the names, the first three find, describe and read input tables. Two preview edits, one for input tables and one for versions, and two apply or make edits to input tables. The listing says that Claude can only reach what your Abacum user can see, and the page advises using plugins only from developers you trust.